SSE event IDs in the Model Context Protocol (MCP) were previously scoped as "globally unique across all streams within that session." SEP-2567 (created 2026-03-11) removes sessions and re-scopes the constraint: each ID is globally unique across all streams the server manages. The purpose is that a `Last-Event-ID` value resolves to a single stream. The existing guidance that event IDs encode their originating stream already implied this.